An administrator at a research lab hosts a shared server over HTTP. A colleague's experimental client asks for a draft revision of the protocol that the lab knows about but decided not to build, and the administrator needs a clean way to decline.

`UnsupportedProtocolVersionError` in the Model Context Protocol (MCP) specification version 2026-07-28 fits this case. A server returns it when the request's protocol version is either unknown to it or unsupported, and a known experimental or draft version that the server chose not to implement counts as unsupported. The code is -32022, defined by the constant `UNSUPPORTED_PROTOCOL_VERSION`. For HTTP, the status of the response MUST be `400 Bad Request`. The same error answers a client that sends a version the server has never heard of, so one handler serves both situations.